Finding Claude Code usage numbers starts with knowing how the organization accesses Claude. If it runs on Claude Platform on AWS, the figures are on the Claude Console's **Usage** page. If it is a Claude Enterprise organization asking about claude.ai users, it needs an Analytics API key, in place of an Admin API key, and the Claude Enterprise Analytics API. An organization working with the Claude API can request the data with Admin API credentials from the Claude Code Analytics API.